**Handling Claude Fable 5 blocks on Bedrock, Vertex AI, Foundry or in batches**

A team calling Claude Fable 5 through Amazon Bedrock, Vertex AI, Microsoft Foundry or the Message Batches API cannot currently use server-side fallback, which is limited to the native Claude API and Claude Platform on AWS. The fallback after a safety classifier block has to run in the client instead. Anthropic ships a tool for this in five SDKs (Python, TypeScript, Go, Java and C#): the refusal-fallback middleware. Developers who prefer client-side logic on any platform can choose it too.